# Lint rules for `cache_control` in a Claude API request builder

A team that assembles Claude API requests in a shared helper can check cache markers before sending. A marker is `"cache_control": {"type": "ephemeral"}`, and it defines a breakpoint at which the cached prefix ends. Three rules catch common slips.

**Rule A: mark the `mcp_toolset` entry itself.** Helper code has no reason to work out which MCP tool comes last. Tool order inside an MCP toolset is outside the developer's control, so the marker belongs on the entry, and the API applies it to the final tool once the set is expanded.

**Rule B: warn on a second marker in a batch action.** With the computer use and browser use toolsets, a marker on any member `tool_use` or `tool_result` block in the turn is accepted, so the linter shouldn't complain about which block holds it. It should complain about repeats. All markers in a batch take effect at the batch's end and act as one breakpoint, while each one still counts against the limit of four breakpoints per request. The maximum is one per turn.

**Rule C: flag server-tool requests with zero markers.** When a request includes web search, web fetch or code execution and has at least one marker, the API adds a breakpoint on server tool results, letting later iterations of that request's agentic loop read the growing prefix from cache. With no marker at all, that breakpoint isn't added. The marker from Rule A is enough to satisfy this rule.